Sofia is building a viewer that shows a newsroom's editors which abilities their research agent picked up during a long session that has since been summarized. Her first version expects one simple name per entry and fails on most of them.

The entries are `tool_addition` blocks inside the `tool_changes` array of a `compaction` block, the summary that the Claude API's Messages API (`POST /v1/messages`) uses in place of summarized messages, under the compact-2026-09-04 beta. Each one reports a tool that the compacted range made available. Its `tool` field takes one of four types: `tool_reference`, `mcp_tool_reference`, `mcp_toolset_reference` or `tool_definition`. The last carries, by value, the definition in effect at the end of the range.

```json
{
  "type": "tool_addition",
  "tool": {"type": "tool_reference", "name": "search_archive"}
}
```

Sofia's viewer switches on `tool.type` and only reads the entries, because each is to be sent back unchanged.